**Q: Reviewing a PR where a colleague removed `skills-2025-10-02` from our Claude API calls. I thought Skills needed that header, at least when loading them in a Messages request. Should I reject it?**

The header removal is valid. Agent Skills and the Skills API (`/v1/skills`) left beta on the Claude API on August 19, 2026, and requests no longer require the `skills-2025-10-02` beta header. That includes the case you're worried about: Messages API requests that load Skills through the `container` parameter work without it too.

Other code paths that haven't been updated are also fine, because requests that still send `skills-2025-10-02` continue to work unchanged. Anthropic publishes a migration guide, "Migrate from `skills-2025-10-02`", for moving an existing integration off the header, which is worth checking the PR against.